**Do I enable Claude Tag read-only mode per channel, and is it only for the web admin?** *I figured each channel had its own lock, and that Slack needed a separate one.*

Neither assumption holds. Claude Tag read-only mode, which limits the changes people can make to Claude Tag by hand, is an organization setting, and an organization owner is the person who turns it on. Once it is on, both claude.ai and Slack refuse the restricted kinds of manual change, such as turning Claude on or off or changing its instructions.

Some manual changes are still allowed as exceptions. The mode supports pipelines built on the Claude Tag API, a beta that only Claude Enterprise organizations can use.